A TypeScript Agent SDK session in `bypassPermissions` or `auto` mode skips per-action prompts, yet one MCP server's tools may still warrant review. That single server can be given a stricter permission mode than the session's, and a later `null` removes the restriction. The override can never widen what the session allows. With TypeScript SDK v0.3.187 or later and streaming input mode, which is required, call `setMcpPermissionModeOverride()` on the `Query` object.

```typescript
// q is the Query object returned by query(), in streaming input mode
await q.setMcpPermissionModeOverride("my-server", "default");
await q.setMcpPermissionModeOverride("my-server", null); // clear it
```